**Two ways to handle `constraints/iam.allowedPolicyMemberDomains`**

`constraints/iam.allowedPolicyMemberDomains` accepts only whole organizations, so you can't add individual accounts to it. If it applies to the Google Cloud project for your Enterprise Frontier Safeguards (EFS, beta) customer-owned storage, pick one approach:

1. Enforce `constraints/iam.managed.allowedPolicyMembers` on this project, listing your own organization and the required accounts (Anthropic's service accounts and the project's Cloud Storage service agent), and then override `constraints/iam.allowedPolicyMemberDomains`.
2. Remove the constraint from this project, apply the Terraform setup file, and restore the constraint. Any later apply that adds or replaces a grant needs the same sequence.